**Planning a cron setup: one job submits a Claude message batch on the 1st of the month, and another collects the output on the 1st of the next month. Any problem with that timing?**

Yes, the collection runs too late. With the Message Batches API, results stay available for 29 days, and those days are counted from the moment the batch was created. A month of 30 or 31 days puts your second job past that window.

There is no need to wait that long anyway. Most batches complete within 1 hour, and the maximum is 24 hours. Schedule the collecting job for shortly after the 24-hour mark, or poll the batch and fetch the results once it has finished.